**`base_url` and `model` when an OpenAI SDK targets Claude**

In the OpenAI Python SDK, `base_url` decides where requests are sent and `model` decides what answers them. Claude's OpenAI SDK compatibility layer needs both changed: `base_url` becomes the Claude API endpoint `https://api.anthropic.com/v1/`, and `model` becomes a Claude model name, for instance `claude-opus-5-6`. The client library has to be an official OpenAI SDK.

```python
import os
from openai import OpenAI

client = OpenAI(
    api_key=os.environ.get("ANTHROPIC_API_KEY"),
    base_url="https://api.anthropic.com/v1/",
)
client.chat.completions.create(
    model="claude-opus-5-6",
    messages=[{"role": "user", "content": "Name three rivers."}],
)
```